Seven pairs of opposites can locate a brand's voice: casual, conversational or formal, institutional; peer-level, collaborative or expert, authoritative; direct, matter-of-fact or warm, empathetic; simple, accessible or technical, precise; calm, measured or bold, energetic; serious, earnest or playful, witty; and established, proven or cutting-edge, forward-looking. In that order, these spectrums are called Formality, Authority, Emotion, Complexity, Energy, Humor and Innovation. They come from the brand-review skill (`/brand-review`) of the Marketing plugin in Anthropic's anthropics/knowledge-work-plugins repository, which uses them when defining or evaluating brand voice.